**Can I break Claude costs down by Project name?**

*I want spend per claude.ai Project, labeled with the names, and filtered to one RBAC group. Any plan can do this, right?*

Each part of that hits a limit. In the Claude API's beta `GET /v1/organizations/analytics/cost` endpoint, the `claude_project_id` dimension is for Claude Enterprise organizations only. Where the organization can't use it, a request that groups or filters by it gets a 400.

The value is the Project ID, for example `claude_proj_...` or `chan_...`, and never the Project name, so this field won't supply your labels. Grouping by `claude_project_id` also cannot be combined with `group_by[]=rbac_group_id` or with the `rbac_group_ids[]` filter, which rules out narrowing the per-Project report to one group.